**Test plan for a `stop_reason` handler (Claude Messages API, Python SDK)**

Before shipping an agent on `claude-opus-5-6`, feed its handler stub responses that cover each value of `stop_reason`, the field stating why Claude stopped. These tests assume that Resumable Messages (beta) is not enabled.

**Test 1: routing.** The handler should always read the field, for example with `match response.stop_reason:`. Confirm that `"tool_use"`, `"max_tokens"`, `"model_context_window_exceeded"`, `"pause_turn"` and `"refusal"` each reach a separate case.

**Test 2: default branch.** Pass `end_turn`. Expect the first text block, or `""` when none exists:

```python
next((block.text for block in response.content if block.type == "text"), "")
```

**Test 3: schema failure.** The default branch counts unlisted values as complete. If the agent uses structured outputs or strict tools, pass `schema_enforcement_failed` and confirm that a dedicated case catches it before the default does.

**Test 4: truncation notice.** Unless the agent continues generating from the cutoff, both truncation values should add a notice to the text:

```python
if response.stop_reason == "max_tokens":
    note = "[Response truncated due to max_tokens limit]"
else:
    note = "[Response truncated due to context window limit]"
return f"{text}\n\n{note}"
```

**Test 5: pause loop.** Server tools can produce `pause_turn`, and the retry loop calls:

```python
client.messages.create(
    model="claude-opus-5-6",
    max_tokens=4096,
    messages=messages,
    tools=tools,
    container=container_id,
)
```

Check four behaviors:

- The first call sends `container_id = None`.
- After a pause, `response.content` is appended as an assistant message, and `container_id` becomes `response.container.id` when `response.container` exists.
- The loop returns as soon as `stop_reason != "pause_turn"`.
- With `max_requests=5` and five paused stubs, it makes five calls and returns the last response.